After a bullet list has been turned into a visual layout, a presenter may still want to shift a block, change its size or color, or reword its text. Each of those changes can be made to one element at a time, because the layout consists of native PowerPoint shapes and text boxes and is not a static image. That is how Claude for PowerPoint creates the visual layouts it adds to slides.